A restaurant owner is sending figures to her bank for a loan meeting. One number can't be worked out from her records, and she would rather not leave a blank line on the page.

Anthropic's Small Business plugin for Claude takes a position on this in its "Absent is not zero" file. The file says the owner does not need the mechanism behind a data problem; the owner needs to know which numbers to trust. When something genuinely cannot be determined, the plugin's skills should say that and stop. In the file's words, "A named gap is useful. A fabricated zero is worse than silence."

Two reasons are given: the owner acts on the figure, and these outputs get forwarded to banks, boards and accountants. A stated gap tells the owner which line is unresolved before the report travels further.